Orshot describes its rendering as "deterministic template rendering". According to its connector listing in the Claude marketplace, this means that "your template plus your data produces the same output every time". Orshot generates images, PDFs and videos from templates, so by Orshot's account a render repeated with an unchanged template and unchanged data returns the same result.